**Q: A teammate told me Claude can edit YouTrack tickets and even record hours, not only read them. I was a little skeptical. Was she right?**

She was right. The YouTrack plugin for Claude includes tools that create and change issues. New work is created with `create_issue` or `create_draft_issue`, and existing issues are changed with `update_issue`. Four more tools handle particular parts of an issue: `add_issue_comment` for comments, `change_issue_assignee` for the assignee, `link_issues` for links between issues, and `manage_issue_tags` for tags. Recording hours is covered too, since the plugin offers `log_work` for logging time.